# Decision guide: what does your organization need to do to get onto Claude Tag?

Claude Tag succeeds the earlier per-user Claude in Slack app (Claude Code in Slack included) inside the same Slack app and under the same `@Claude` handle. No data moves, so the work depends on your starting point.

**Are you on a Team plan with the single Respond in channels switch?** Then stop here. Such an organization has no **Claude Tag version** controls, and no migration is needed.

**Is the Slack workspace paired with your Claude organization?** Look at `claude.ai/admin-settings/claude-tag`.

* *Paired:* the workspace is already on Claude Tag. Channels and linked-user DMs use the New version (Claude Tag) by default, without per-channel setup.
* *Not paired:* run setup. One sign of this state is that, in a workspace no organization has paired, anyone who mentions or messages `@Claude` is told that the workspace isn't set up for Claude Tag.

**Do you need to re-enter your old restrictions?** No. The allowed users and the verified-domain restriction from Claude in Slack carry over.

**Does a Slack admin need to touch the app?** Only when the earlier install predates a permission that Claude now uses. You find out during pairing, because the reply to `@Claude connect` says so and includes an install link. A Slack admin clicks that link and approves the consent screen, which installs over the existing app. In every other case no app-side action is needed.

What does change for organizations that migrate is who Claude acts as and who sets it up, so plan admin time for configuration rather than for moving data.